**Team style guide: five rules for Claude API code in Go**

These rules apply to our services that use the Anthropic Go SDK.

**Rule 1. Let the content's location pick the document source.** PDF bytes in memory go in `anthropic.Base64PDFSourceParam{Data: b64}`, a PDF on the web goes in `anthropic.URLPDFSourceParam{URL: "https://..."}`, and plain text goes in `anthropic.PlainTextSourceParam{Data: "..."}`. Whichever you choose, hand it to the generic `anthropic.NewDocumentBlock`.

**Rule 2. Omit what the SDK supplies.** A document source's `MediaType` and `Type` are set automatically, so leave them out.

**Rule 3. Send a PDF and its instruction in one message.** Encode first, then pass both blocks to the same call:

```go
b64 := base64.StdEncoding.EncodeToString(pdfBytes)

msg := anthropic.NewUserMessage(
    anthropic.NewDocumentBlock(anthropic.Base64PDFSourceParam{Data: b64}),
    anthropic.NewTextBlock("Summarize this document"),
)
```

**Rule 4. Check each field's shape in the tool-result clearing edit.** `BetaClearToolUses20250919EditParam`, a beta type that clears old tool results under the `context-management-2025-06-27` beta, mixes two styles. `Keep` takes a `BetaToolUsesKeepParam` and `ClearAtLeast` takes a `BetaInputTokensClearAtLeastParam`, both as plain struct values. `Trigger` is a union instead: set its `OfInputTokens` variant to a pointer to `BetaInputTokensTriggerParam`. In all three cases the number goes in `Value`.

**Rule 5. Never display or log a compaction summary.** Under the `compact-2026-01-12` beta, a response from `client.Beta.Messages.New` can include an `anthropic.BetaCompactionBlock` when compaction occurs, and its summary can contain secrets. Code may note that the block is present, and should discard the asserted value:

```go
for _, block := range resp.Content {
    if _, ok := block.AsAny().(anthropic.BetaCompactionBlock); ok {
        fmt.Println("compaction block")
    }
}
```